**Q: To keep requests small in my Rust MCP client, can I strip thinking blocks from the history and send the tool list only on the first request?**

Both shortcuts go against the conversation-history practices in the Rust version of the Model Context Protocol (MCP) "Build an MCP client" tutorial. Assistant blocks, meaning the content blocks Claude returns through the Messages API, should be fed back exactly as they arrived. That includes thinking blocks and their signatures. The tool list belongs on every request, so that Claude can keep calling tools across turns.

The limit the tutorial does recommend is a cap on the number of tool turns per query. Its client uses the `MAX_TOOL_TURNS` constant for this and stops the loop once the query reaches it.